**Same program, two doors: a side-by-side of two admins**

Ines manages Claude Platform for a manufacturer, and Karim manages Claude Models on Google Cloud (Anthropic managed) for a retailer. Each applies for Enterprise Frontier Safeguards (EFS), currently in beta, in Anthropic's Verification Portal.

| Stage | Ines (Claude Platform) | Karim (Google Cloud, Anthropic managed) |
| --- | --- | --- |
| Entry point | https://portal.anthropic.com/programs/efs-application | **Open Verification Portal** on the Console's Grants or Programs page, https://platform.claude.com/settings/grants |
| Sign-in | Console account, or a new account with **Company or organization** selected | Possible only from the Console |
| Next click | Selects the organization that applies | **Apply** on the **Enterprise Frontier Safeguards** card |
| Form | **Start application**, then the prompts | **Start application**, then the prompts |
| Decision | Emailed by Anthropic | Emailed, though it might not arrive, so he checks the portal too |

An admin on Claude Platform on AWS would follow Karim's column.

The waiting period looks alike for both. The application's page gives the expected time of the decision and flags anything that needs an answer or another try. Both companies plan to accept the EFS terms, so Ines and Karim use the interval to prepare for the program requirements, which can take time to meet.

Suppose both pages end up showing **Not eligible yet**. That status appears when Anthropic didn't approve an application, and also when an approval has ended. Ines's page states when she can apply again, so she waits until then and clicks **Apply again**. Karim's page gives no such time, so his step is to click **Contact support**.